Paper and ink prices change weekly, so a print shop has Claude look them up on supplier sites. The browser automation currently runs on the front-office PC, which mounts the shop's file server and can open the router's admin page. A small spreadsheet-writing tool that Claude also calls runs there too.

The Claude API's browser use tool executes entirely in the developer's environment, so placement matters. Move both the browser and the executor (the code that carries out Claude's calls) into a dedicated container or virtual machine with minimal privileges, a fresh profile that holds no credentials, and no access to sensitive filesystems or internal networks. The spreadsheet tool needs the same isolation, as does any tool run alongside the browser.

Also block loopback, link-local and private address ranges unless the task needs them. Reading public supplier pages needs none of them.